**Half our jobs use Claude Opus 4.7 and half use Claude Opus 4.8. Do the headline changes differ when we consolidate on Claude Opus 5.6?**

The summary is the same for both starting points. Compared with either Claude Opus 4.7 or Claude Opus 4.8, Claude Opus 5.6:

- costs less per token,
- always has thinking on,
- doesn't let you force a tool call,
- defaults to a lower effort level.

In Messages API terms, leave `thinking` out or set its type to `"adaptive"`, and keep `tool_choice` at type `auto` or `none`. Breaking either rule can return a 400 error. If a job depends on a tool being called, request it in the prompt.

Other changes exist beyond these four, and each starting model has its own checklist, so work through both.